**Whose approval `review-crew / people` counts**

`review-crew / people`, the approval check in Anthropic's pr-review-crew quickstart, counts a person only when three things hold: they have write access, they wrote none of the pull request's commits, and their latest review approves the current head. The person who opened the pull request never counts. Anyone who committed to it is excluded as well, and that includes a reviewer who accepted one of the crew's suggested changes.